While tidying a cluttered CI configuration, Lucía finds several Google-related variables for Claude Code and needs to know which ones she cannot delete.

Her pipeline uses Claude Models on Google Cloud (Anthropic managed), the Anthropic-run Claude API reached through a Google Cloud project, on Claude Code v2.1.307 or later. Two variables are marked as required.

`CLAUDE_CODE_USE_ANTHROPIC_GOOGLE_CLOUD` is always needed. A value of `1` tells Claude Code to send its model requests to this provider.

`ANTHROPIC_GOOGLE_CLOUD_WORKSPACE_ID` holds the workspace ID, which begins with `wrkspc_`. It is mandatory with one exception: it may be omitted when `ANTHROPIC_GOOGLE_CLOUD_BASE_URL` is set, the variable that replaces the base URL Claude Code would otherwise build. Lucía's job sets no base URL, so she keeps both:

```bash
export CLAUDE_CODE_USE_ANTHROPIC_GOOGLE_CLOUD=1
export ANTHROPIC_GOOGLE_CLOUD_WORKSPACE_ID=wrkspc_01ABCDEFGHIJKLMN
```